# Decision guide: is AI Fluency for Scientists (beta) the right course?

AI Fluency for Scientists (beta) is a Claude Academy course, presented as a structured program that teaches how to approach work in an AI-fluent way. Four questions help decide whether it suits a given learner.

**Is your work in the life sciences?** The intended audience is working scientists in that area, whether they work at the bench, computationally or in the clinic. Prior experience with AI is not required.

**Does the time commitment fit?** There are 40 lessons, totalling about 3 hours. A single lesson runs 2 to 7 minutes, and most lessons are hands-on exercises done in Claude.

**Do you need a credential?** The course offers no completion badge, so someone who must show a badge will not get one from it.

**Are these the skills and tools you want?** By the end, a learner should be able to:

- get help analyzing sensitive data without sharing the data
- ask for answers that can be checked, with the code, assumptions and sources shown
- hand off a whole workflow and test whether the result can be trusted

Learners also build three things:

| If you want to... | You build... |
|---|---|
| Stop explaining your research | A workspace where Claude already knows it |
| Follow new papers in your field | An agent that finds them and reports to you every week |
| Judge a new model | A five-task benchmark that shows whether it is better at your work |

A bench scientist who has never used an AI tool, has about 3 hours and wants a weekly report on new papers fits the course. A person whose main goal is a badge does not.